The treasurer of a community theater has a web agency's quote on his desk and an opening night three weeks away. He wants to know whether an AI website builder would change either the price or the wait.

Anthropic's customer case study of Rocket (Rocket.new), a platform that uses Claude to generate websites from a single prompt, offers a direct comparison. A comparable website project that might cost around $20,000 through a traditional agency and take a month to deliver can, according to the case study, be generated on Rocket in roughly 15 minutes for about $200.

The figures are all approximate, and the agency price is given as what such a project might cost. The treasurer can treat them as the case study's claim about scale: about $200 against about $20,000, and about a quarter of an hour against a month.